**What is the review step of the clinical-note-extract skill supposed to accomplish?**

Step 4, called review output, has two jobs. The clinical-note-extract skill, part of the healthcare plugin in Anthropic's GitHub repository anthropics/healthcare, pulls structured fields out of clinical notes according to a schema of variables. Its fourth step first presents that extraction in a form a clinical reviewer can verify line by line in seconds, and then hands off the structured JSON. The order matters: the human-readable review comes first, and the machine-readable output follows. In practice the review is a table with one row per variable, where each value sits beside the verbatim text from the note that supports it.